# Profile: Taylor McCaslin's account of Claude at GitLab

Taylor McCaslin is the GitLab voice in Anthropic's Claude Enterprise case study on the company. As product lead for AI and ML tech, McCaslin focused on putting Claude's AI capabilities in the hands of team members across departments, from engineering to marketing. The views below are McCaslin's, as the case study reports them.

On using the same technology inside and outside the company, McCaslin said: "By using the same Claude models internally that we offer externally, we're better able to build AI solutions that we trust and use ourselves."

Regarding Anthropic as a supplier, McCaslin said GitLab agreed with its focus on alignment, trust and safety, which "felt incredibly aligned and ready for business at scale." The case study adds that Anthropic's commitment to data privacy and user protections impressed GitLab.

Adoption was broad, in McCaslin's telling: Claude was "the most utilized new tool I've seen." Team members reported turning to Claude for Work for writing, brainstorming, research and problem-solving.

McCaslin described Claude as feeling like an extension of team members' work and expertise. It let GitLab take on more complex tasks and deliver greater impact, McCaslin said, while ensuring that GitLab's IP (intellectual property) remained private and protected.

Looking ahead, McCaslin called Anthropic a leader in model development, particularly in the speed of releasing models, which are "constantly getting better, faster, and cheaper." GitLab was eager both to integrate Claude further into its products through the Anthropic API and to drive internal adoption.